**Resolving or reopening a Google Drive comment**

Marking a comment as resolved is done by posting a reply whose body is `{"action": "resolve"}`, and `{"action": "reopen"}` reverses it. An ordinary reply sends `{"content": "..."}` to the same place, `/files/{fileId}/comments/{commentId}/replies`. Starting a new comment also uses a `{"content": "..."}` body, with `anchor` or `quotedFileContent` added when it should be anchored, and goes to `POST /files/{fileId}/comments`. This is how the google-drive-api skill in Anthropic's claude-tag-plugins describes the Google Drive API v3, whose comment endpoints also need `fields=` set explicitly.